**Steady traffic, slow follow-ups and the choice of Claude cache lifetime**

Every time cached content is used on the Claude API, its lifetime is renewed, so a prefix that is reused often stays available under the standard setting. That setting is prompt caching's default minimum TTL (time to live) of 5 minutes. Trouble arises when responses are long and the following request may begin only after those minutes have passed. For that pattern, and whenever five minutes falls short, the setting to choose is the 1-hour cache TTL.